**Q: Every Zoom Team Chat bot message needs a title header, right?**

No, the header is optional. According to the message card reference in the partner-built Zoom plugin (in Anthropic's knowledge-work-plugins repository), every chatbot message is a JSON object with a `content` object. Inside it, `head` is an optional header, with `text` for the title and `sub_head: { "text": ... }` for a subtitle. The `body` is an array of components, and each component states its kind in a `type` field.

```javascript
{
  "content": {
    "head": {          // Optional header
      "text": "Title",
      "sub_head": { "text": "Subtitle" }
    },
    "body": [          // Array of components
      { "type": "message", "text": "Content" },
      { "type": "actions", "items": [...] }
    ]
  }
}
```

A message can therefore leave out `head` and carry its content in `body`.